The `ant` command-line tool accepts neither a token provider (a function that returns an access token) nor a Google credentials object when it uses Claude Models on Google Cloud (Anthropic managed). Those two options are for the SDK client. In the CLI, the token always comes from Application Default Credentials (ADC). You can confirm that ADC works before running `ant`:

```bash
gcloud auth application-default print-access-token
```